**Q:** Once sandboxing is on in Claude Code, everything Claude does is sandboxed, file edits and web fetches included. Correct?

**A:** No. Bash sandboxing covers the shell commands Claude runs with the Bash, PowerShell, and Monitor tools, plus the programs those commands start. For these, your operating system limits where files can be written and which hosts can be reached.

Claude's file and web tools, such as Read, Edit, Write, WebFetch, and WebSearch, run outside the sandbox and follow your permission rules. Apps that Claude controls through computer use run unsandboxed as well. So do the git commands that Claude Code runs for features such as worktrees. To control what Read or WebFetch can do, use permission rules.